The Omega Point connector for Claude has one stated prerequisite, which is an Omega Point account. Each user authenticates with their own credentials, and the data visible to that user is limited to what they are entitled to see. These conditions appear in Omega Point's listing on the Claude marketplace, where the connector is offered for portfolio risk and performance analytics.